**Worked example: building an `install-plugin` URL for the Claude Code VS Code extension**

Priya wants to send colleagues links that lead straight to installing particular Claude Code plugins. The VS Code extension provides the base URL `vscode://anthropic.claude-code/install-plugin` for that purpose.

**Step 1: a plugin from Anthropic's official marketplace.** She begins with `code-review`:

```text
vscode://anthropic.claude-code/install-plugin?plugin=code-review&marketplace=anthropics/claude-plugins-official
```

This link also serves as her template, since other plugins need only different `plugin` and `marketplace` values.

**Step 2: a shorter version.** The default for `marketplace` is `anthropics/claude-plugins-official`, so she can omit the parameter and reach the same plugin:

```text
vscode://anthropic.claude-code/install-plugin?plugin=code-review
```

**Step 3: her own marketplace.** Priya's `lint-helper` plugin is listed in a marketplace hosted in the GitHub repository `priya-dev/plugins`. The default no longer fits, so she sets `marketplace`. The parameter takes the marketplace's source, not its name. A source can be a GitHub `owner/repo`, an `https://` URL, or a git SSH address such as `git@github.com:owner/repo.git`. She uses the first form:

```text
vscode://anthropic.claude-code/install-plugin?plugin=lint-helper&marketplace=priya-dev/plugins
```

**Step 4: a fixed tag.** She wants the link tied to her tag `v2`. A marketplace outside the `anthropics` GitHub organization, as hers is, can be pinned to a branch or tag by ending the `marketplace` value with `%23` followed by that name:

```text
vscode://anthropic.claude-code/install-plugin?plugin=lint-helper&marketplace=priya-dev/plugins%23v2
```